CLAUDE.md files and output style instructions in Claude Code are not part of the system prompt, which is the set of instructions Claude reads ahead of your conversation on every request. Claude Code delivers both inside the conversation itself. They arrive as system reminders, the messages that Claude Code adds to a conversation to give Claude context.